Two sets of instructions disagree about renewing tokens, and the developer of a video-subtitling tool, which has both Claude account login and Linked billing, has to pick one for the login flow.

Signing in with Claude (in beta) shares a lot with Linked billing: OAuth endpoints, client authentication, token requests, lifetimes, redirect URI rules, and definitions of terms. The tool can reuse its handling of those. Where a sign-in-specific rule differs from the shared OAuth rules, the sign-in rule governs sign-in requests.

Refreshing is such a case. The general refresh rules cover billing connections only. For sign-in, each refresh returns a `refresh_token` that replaces the old one, which stops working with no grace period, and the app sends one refresh at a time. Resending a replaced token might also end the newest tokens.